An edit button is what the developer at a ferry operator keeps looking for. Her Claude Enterprise integration began by reading events, now it must show organization names and roles too, and she wants to add one permission to the existing credential.

Claude's Compliance API does not let a key's permissions grow. The scopes of a Compliance Access Key (`sk-ant-api01-...`, created in claude.ai) are immutable after creation. A Console Admin API key (`sk-ant-admin01-...`) is fixed in the same way: it gets its Compliance API scopes when created and never gains more.

The fix is a replacement. The primary owner or an organization owner creates a new Compliance Access Key with every scope the integration needs, here `read:compliance_activities` and `read:compliance_org_data`. The developer stores the new secret, which is displayed only once, and points the integration at it. Then the old key is deleted.